One unacceptable term can make the rest of a contract review moot, so it is checked first. When a vendor agreement contains the "one thing" that the team's playbook names as its deal-breaker, the memo gets a block headed "⛔ DEAL-BREAKER PRESENT". It cites the offending clause by number as a hard no and recommends either pushing back with specific alternative language or walking away if the counterparty won't move. Any detailed review is called moot until that is resolved. Claude follows this as Step 2 of vendor-agreement-review in the commercial-legal plugin from anthropics/claude-for-legal.